A data scientist asks Claude, in a local Cowork task in Claude Desktop, to install a library. The download fails because the package registry can't be reached, so he has been copying files into his folder by hand.

Cowork (local mode) runs shell commands in a virtual machine on his computer, and an Owner sets which hosts it can reach. In **Organization settings > Capabilities**, under **Code execution**, the Owner does the following:

1. Turn on **Allow network egress**.
2. Select a preset list of domains under **Domain allowlist**.
3. Add each domain the organization needs under **Additional allowed domains**.

His organization is on Claude Enterprise with the HIPAA configuration applied, so the **All domains** option of **Domain allowlist** is unavailable. The Owner picks another preset. The toggle also applies to code execution in chat.